**One Claude Cowork run, two incident documents**

Your team may want to see which deploys are suspected, while the review sent to customers should stick to what the impact was and how it will be remediated. Claude Cowork can deliver both without a second run. Extend the incident review prompt with the line "write an internal appendix with the suspect deploys; keep the customer doc to impact and remediation", a practice known as separating internal from external.